An old notebook from a warehouse route-planning prototype contains the line "give the model a fixed token allowance for reasoning, then tune it by hand." A new hire rebuilding the planner on Claude Opus 5.5 wonders what number to pick.

The note describes extended thinking, the manual `budget_tokens` mode found on earlier Claude models. Claude Opus 5.5 works differently. It uses adaptive thinking: the model decides how much to think, and the effort parameter steers that decision. The new hire's tuning work therefore moves to effort, which defaults to `medium` for Claude Opus 5.5 on the Claude API.

The same approach carries across most of the current lineup. Adaptive thinking is always on for Claude Fable 5.2, Claude Opus 5.6 and Claude Sonnet 5.6, as it is for Claude Opus 5.5. Claude Haiku 5.5 is listed simply as "Adaptive", without the always-on label.